**Setup check for a Linked billing app**

The OAuth app's page in the Claude Console shows whether setup for Linked billing (beta) is complete. Confirm the following:

* No warning says that the app can't authenticate.
* The **Client authentication** tab displays your identity provider and its **Expected audience**.
* That tab also displays your operator service account and the app's default workspace.
* The **Permissions** tab displays `billing:attribution` turned on under **Billing**.
* If you chose refresh tokens, **Offline access** is turned on there as well.